**A while back I turned off the bootstrap trust setting in Claude Desktop's configuration window, exported the profile and deployed it by MDM. Users still never get asked to approve anything. Didn't turning it off take care of that?**

It may not have, depending on the version you exported from. Before Claude Desktop 20.10192.0, a profile exported from the in-app configuration window left out `trustBootstrapDelivery` when the setting was turned off. Without the key the default applies, and when machine-scoped device management sets `bootstrapUrl` (the address of your configuration server), that default is to trust delivered values without prompting.

To fix it, open the configuration window in Claude Desktop 20.10192.0 or later, select **Ask each user** in the **Trust bootstrap-delivered settings** menu, and export the profile again.